**I'm coding a cost estimator for several Claude models. Can the prompt cache read multiplier be one constant?**

Make it a per-model lookup, because the price of a prompt cache read, as a share of base input price, differs by model:

- **2.5%:** Claude Fable 5.2, Claude Fable 5.1, Claude Mythos 5.2, Claude Mythos 5.1
- **5%:** Claude Opus 5.6, Claude Opus 5.5, Claude Sonnet 5.6, Claude Sonnet 5.5
- **10%:** the general rate for other models

Some test values per million tokens: Claude Sonnet 5.5 at $2 input reads for $0.10, Claude Opus 5.6 at $4 reads for $0.20, and Claude Fable 5.2 at $8 also reads for $0.20. A hardcoded 10% would double the first two results and quadruple the third.